**Ready on day one, documented for oversight**

To support a firm's recordkeeping and oversight, the activity in its Claude workflows can be documented. To let an independent Registered Investment Advisor (RIA) practice begin right away, the approval steps, workflows and connectors it needs are in place from the first day. Both statements are Anthropic's claims about Claude for Financial Advisors, the plugin that it describes as arriving already configured for an independent practice.